A pharmacy-stock forecasting job opens each run with four messages assembled from different data feeds. When one feed produces a malformed message, the developer wonders whether a half-started session is now working from three of the four inputs.

No such session exists. Claude Managed Agents validates a session's `initial_events`, the events sent along with the create request, on an all-or-nothing basis. If any one event fails, the whole request is rejected and no session is created. The three valid messages are not delivered either.

The per-event content rules are the same as on the send-events endpoint, so an event that would fail when posted after creation also fails here. Any checks the job already applies before sending events can be reused on the opening list. Recovery consists of correcting the bad message and repeating the create call with the full list.